A boutique adviser's intern has to finish a pitch deck in the firm's navy and grey. She finds ready-made PowerPoint markup for arrows and logos and wonders whether to paste it in wholesale.

The markup comes from the PowerPoint XML Reference in the pitch-deck skill of the Pitch Agent plugin, in the GitHub repository anthropics/financial-services. It gives OOXML patterns, meaning raw PowerPoint XML, for arrows, chevrons, text boxes, filled shapes, images and connector lines. The reference says these are for "reference and targeted modifications" of existing elements, not wholesale construction. Shapes, text boxes and images should be created with the python-pptx library wherever it provides an API, since initial shape creation in raw XML risks shape ID collisions.

Its colors are not meant to be kept either. Values such as `E67E22` and `D35400` are placeholders, so she replaces them with her template's brand colors.